**Q: What config does the launch-your-agent skill begin with before I've customized anything?**

Every Claude Managed Agents build made with launch-your-agent, the Claude Code skill in the GitHub repository anthropics/launch-your-agent, begins from the same baseline. There is one agent. It runs the newest Opus-class model, has the full `agent_toolset_20260401` toolset, and uses the `always_allow` permission policy. Alongside it sits one cloud environment with `unrestricted` networking and no extra packages installed.

The skill's founder interview then works out what the first version (v0) needs beyond that baseline. Extra packages, for example, are added to the environment when the task's inputs call for heavy parsing libraries.